**Q: We're moving one of our two plants to a different shift pattern, and I spent a good while getting the Claude for Manufacturing setup right. My understanding is that updating the shifts won't reset the rest. Have I got that right?**

Yes. The config profile contract in the Claude for Manufacturing plugin states the rule directly: "Reconfigure never wipes unrelated configuration." A reconfigure is an update to the plant profile, the setup file that every skill in the plugin reads at run time.

Your case is the contract's own example: a shift pattern change touches one site block. The other plant's block is unrelated to that change, so it stays as it was, along with unrelated settings such as templates and vocabulary. The contract also calls for showing the current and proposed values side by side and changing only what you confirm.